The bookkeeper at an online sheet-music store asks a plain question before the team ships a Claude-powered practice coach: on which bill will the charges show up? The developer is still choosing among three of the cloud offerings that let a team keep its existing account and billing.

The billing channel follows the offering. Claude Platform on AWS, which Anthropic operates, is billed through AWS Marketplace. Claude Models on Google Cloud, operated by Anthropic or Google, is billed through Google Cloud. Microsoft Foundry provides Azure-native endpoints and is billed through the Azure Marketplace. If the store already pays Microsoft for Azure, Microsoft Foundry puts the practice coach on the Azure Marketplace. If it prefers the AWS side, choosing Claude Platform on AWS means the bookkeeper watches AWS Marketplace. A store on Google Cloud sees the charges billed through Google Cloud.